Claude Managed Agents, Anthropic's feature for creating autonomous agents, is offered on four platforms, and its status is beta on every one of them:

- Claude API
- Amazon Bedrock
- Claude Platform on AWS
- Claude Models on Google Cloud (Anthropic managed)

Amazon Bedrock and Claude Platform on AWS are two separate entries in this list of supported platforms.